**A first experiment: asking for a directory listing**

Getting `claude-opus-5-6` to propose a shell command that lists Python files takes one short request with the Anthropic Python SDK:

```python
client = anthropic.Anthropic()

response = client.messages.create(
    model="claude-opus-5-6",
    max_tokens=1024,
    tools=[{"type": "bash_20250124", "name": "bash"}],
    messages=[
        {"role": "user", "content": "List all Python files in the current directory."}
    ],
)

print(response)
```

The printed response holds a command for your program to execute in its own shell. The entry in `tools` is what makes that possible: it declares the Claude API bash tool, using the version string `bash_20250124` and the name `bash`.